**Who actually runs the code when Claude uses a tool? I keep seeing different answers.**

Both answers you've seen can be right, because Claude Platform has three approaches to tool use and they split on exactly this point. Claude never runs anything on its own; it emits a structured request, and someone else executes it.

With user-defined client tools, you write the schema and your application runs the operation. With Anthropic-schema client tools (`memory`, `bash`, `text_editor`, `computer`, `browser`), Anthropic publishes the schema, but execution still falls to your application. Only server-executed tools (`web_search`, `web_fetch`, `code_execution`, `tool_search`) are run by Anthropic. That makes two approaches where the developer executes and one where Anthropic does.